Managed Agents: Sentry Autofix is a quickstart in Anthropic's claude-quickstarts repository that fixes a production error by pull request, using Claude Managed Agents and the Sentry MCP server. Each Sentry issue gets a webhook-driven session. The agent reads the stack trace and Seer's root cause analysis, reproduces the bug with a failing test in a mounted GitHub repository, and pushes a branch. The host then opens the pull request through a custom tool, so a person reviews every fix.